Server-side compaction on the Claude API is a beta feature. The models it is available for are Claude 4.6 and later models, plus Claude Mythos Preview. On those models, compaction summarizes earlier parts of a conversation automatically on the server, which allows the conversation to run past the context window limit.